**Claude Desktop messages for an SSH connection that never opened**

`Host did not respond`, `Host unreachable`, `Host name not found`, `Connection refused`, `Connection timed out`, `Network error`, `SSH handshake failed` and `Host closed the connection` all mean one thing in Claude Desktop: your computer couldn't open an SSH connection to the remote machine. Follow the steps for timeouts and jump host failures if the machine takes more than 30 seconds to respond, or if you reach it through a jump host (a machine between yours and the remote one) or a `ProxyCommand`. Otherwise, or if the message persists, run `ssh` in a terminal to try the connection.